# On-call runbook: a Claude request that ran out of time

This runbook applies to Messages requests that enable Resumable Messages, the Claude Platform beta (header `resumption-2026-10-08`) in which a stopped turn can be continued with a resumption token. For these requests, follow the Resumable Messages rules. They take the place of the steps that another feature's documentation gives for the same stop.

**1. Find the limit that applied.** The server timeout caps how long the API works on one request. With no setting it is 60 minutes. A caller that sends the beta header can lower it through `server_timeout_minutes`, a top-level integer from 15 to 60.

**2. Read the status and the stop reason.** Reaching the limit normally produces a 200 response with `stop_reason: "server_timeout"`. Don't escalate because the stop came before the configured number of minutes, since an earlier stop is possible.

**3. If a token came back, resume.** The procedure is the one used after a `max_tokens` stop, so the same code path serves both.

**4. If no token came back, confirm it in `stop_details`.** At `server_timeout`, `max_tokens` or `pause_turn`, a tokenless stop carries this fragment:

```json
{
  "stop_details": {
    "resumption": { "type": "unavailable" }
  }
}
```

The Java and PHP SDKs call the outer field `stopDetails`. The C# and Go SDKs use `StopDetails` and `Resumption`. The Resumable Messages troubleshooting guidance covers how to continue such a turn under "The response has no token".

**5. If the response is a `timeout_error`, note the two possible causes.** Either the request had produced no new output, or the API couldn't stop it cleanly. With Resumable Messages enabled, the server timeout ends in that error in no other case.